Seven federal income tax rates applied to a single filer's taxable income for 2025. The top rate, 37%, covers income over USD 626,350, and 35% covers USD 250,526–626,350. Below those are 32% on USD 197,301–250,525, 24% on USD 103,351–197,300 and 22% on USD 48,476–103,350. The lowest bands are 12% on USD 11,926–48,475 and 10% on USD 0–11,925. These 2025-only brackets are recorded in the tax-season-organizer skill of Anthropic's Small Business plugin.